**Answering a skeptical stakeholder about a Claude API latency search**

Anyone who compares many latency changes for a Claude API workload on an eval will meet objections to the procedure. These are replies to five of them.

**"Why write rules before we have seen any data on the candidates?"** A rule chosen after its result is visible can be bent toward that result. The rules and the plan therefore enter the report file ahead of the first comparison, and each stage is recorded before the following stage's results are read.

**"Then we are stuck with a bad rule."** No. Rules can be revised mid-search, on the condition that the report shows the reason next to the revised rule.

**"The report says 'undecided'. Just pick pass or fail."** That label means the quality point estimate landed within the noise of the bar, received an extra pass, and stayed inside the noise. The treatment is the same for an estimate slightly over the bar and one slightly under it.

**"Two options tied on speed, and you chose the more expensive one."** A tie means the agreed test for a difference in seconds could not separate them. The tie rule looks at quality first, so the higher-quality option wins. Lower cost decides only after that, and fewer changes from the current setup comes third.

**"The final numbers came from the same tasks as the search."** Tasks are held out for the final re-run only when both the held-out group and the rest stay large enough for the chosen percentile. Without that many tasks, the re-run is a fresh pass on the same ones, and the report discloses it.